Soundness is the property to verify in an eval (a scored test suite for a Claude API application) before its results are used to choose a model, a prompt or a configuration. The check comes first because a broken eval still returns numbers. Those numbers look confident, and they can point in the wrong direction, so a comparison made on an unchecked eval can crown the worse option.